A photo-printing shop's order pipeline is maintained by a small agent team. The developer wants one model for planning and code changes and a different one for narrow jobs such as reviewing and testing, and had assumed that meant separate sessions stitched together by hand.

A single multiagent session in Claude Managed Agents (beta) covers it. The `model` belongs to each agent definition, and every thread in the session uses the model from its own agent's config. A lead can therefore run on `claude-opus-5-6` while a concurrency reviewer and a test writer run on `claude-sonnet-5-6`. In the Python SDK, with prompts and tools left out:

```python
reviewer = client.beta.agents.create(name="Concurrency reviewer", model="claude-sonnet-5-6")
test_writer = client.beta.agents.create(name="Test writer", model="claude-sonnet-5-6")
lead = client.beta.agents.create(
    name="Engineering lead",
    model="claude-opus-5-6",
    multiagent={"type": "multiagent_20261001",
                "subagents": {"type": "enabled",
                              "predefined_agents": [reviewer.id, test_writer.id, {"type": "self"}],
                              "inline_agents": {"type": "disabled"}},
                "workflows": {"type": "enabled", "predefined_agents": [reviewer.id],
                              "inline_agents": {"type": "disabled"}}},
)
```